**Do I list my functions somewhere inside the prompt text?** *New here. I was about to write "you can call get_weather" in my user message to the Claude Messages API.*

There's a dedicated place for them: the `tools` array at the top level of the request, beside `model` and `messages`. Every entry has a `name`, a `description` and an `input_schema` describing the arguments:

```json
"tools": [
  {
    "name": "get_weather",
    "description": "Get the weather forecast for a city.",
    "input_schema": {
      "type": "object",
      "properties": { "city": { "type": "string" } },
      "required": ["city"]
    }
  }
]
```

The schema has `"type": "object"`. Its `properties` declare the arguments, here a string named `city`, and `required` names the ones that are mandatory. Your user message then just asks the question.